Diffing one Messages API request against the next reveals where an application changed its prefix: the `system` prompt, `tools`, and messages ahead of a `thinking` block. Claude Code can perform that comparison on a few captured multi-turn sessions from your own integration and produce a list of every edit location. Ahead of that, it determines whether you are affected at all and uses three billed test requests to verify that a deliberate edit gets reported by the API. These are the Find and Scope steps, respectively, of the `claude-api` skill's `/claude-api preserved-thinking-migration` subcommand.